**Limits of the append-only habits**

The three append-only habits on Claude Platform are returning assistant turns unmodified, sending one fixed copy of `system` and `tools`, and adding updates only as new messages at the end. They free code from further changes for the prefix check, which models with preserved thinking such as Claude Fable 5.1 run on returned thinking blocks, subject to two conditions. Nothing may rewrite the requests on their way to Claude. And code that uses the MCP connector must additionally pin each server's tool list.